More computation at answer time, known as test-time compute, can be applied to a hard visual question by way of image tokens, the tokens that stand for image content. With Claude Fable 5.1, this happens when the model is able to request closer views of a dense chart or similar complex input and examine them. The mechanism that provides it is an image-cropping tool, which sends back the selected region of the image in cropped, enlarged form.